**Where do I configure the Code Modernization pane, and what do `xray`, `commandPrefix` and `legacyDir` control?**

Options for the Code Modernization plugin's early-access live progress pane are set in Claude Code's `/config`, or under `pluginConfigs` in settings. There are six: `system`, `track`, `panel`, `xray`, `commandPrefix` and `legacyDir`. The three you asked about work like this:

| Option | Default | Effect |
|---|---|---|
| `xray` | on | Attaches analysis context to reads of legacy files. |
| `commandPrefix` | `/code-modernization:modernize-` | Sets how the pane writes the plugin's commands. |
| `legacyDir` | `legacy` | Names the read-only tree. |

The analysis context that `xray` attaches is what earlier steps already established about a file, and it is passed along when Claude reads that file.